Starting or stopping the use of a self-hosted runner pool is the only manual environment change (`environment_id`) that claude.ai and Slack accept while Claude Tag read-only mode is on. A similar single opening exists for `instructions` and `model`: the edit has to be made in Slack, and it has to be on a group direct message. Otherwise the mode refuses it. The Claude Tag API is in beta, for Claude Enterprise organizations only.